**Q: We have QuickBooks, Stripe and Shopify all connected. Am I right that growth-pulse takes the QuickBooks figure as revenue and doesn't add the three up?**

That's right. The growth-pulse skill in Anthropic's Small Business plugin tells Claude to pick one revenue source per pulse (the growth brief it produces) and to say which one it picked. When QuickBooks is connected, QuickBooks wins. Payment processors such as Stripe and storefronts such as Shopify then supply only channel and product splits.

The skill's stated reason is that summing across these systems double-counts, sometimes by more than double. In your setup, QuickBooks provides the revenue number, and Stripe and Shopify show how it breaks down.